**Compaction and tool result clearing after a strict mismatch**

Compaction at a token threshold and tool result clearing are two Claude API features that a mismatched strict tool call can interrupt. A strict tool has `strict: true` in its definition so that its inputs follow its JSON Schema. If a call doesn't match that schema, or names a client tool that isn't in the request, these two features might not run again until you send your next request.